**`dialog_dismissed` entries**

`dialog_dismissed` is the TypeScript entry type for a native dialog that a browser driver dismissed, and Python has a matching class:

```python
anthropic.tools.browser.BetaDialogDismissed(kind=..., message=...)
```

```typescript
{ type: "dialog_dismissed", kind, message }
```

With the SDKs' beta browser toolset, each dismissed dialog gets one entry in the state report's `state_changes`. The first three become a line each for Claude, and any others are counted. Local paths in `message` aren't hidden.